Totals by label dropped in an elevator maintenance firm's internal cost tracker after its developer started counting only the new ID of a recently upgraded claude.ai project. She had expected all usage to move over with the upgrade.

It doesn't. An upgrade archives the classic project and creates an upgraded project, with its own ID, in the new projects experience. Usage from chats and sessions that started before the upgrade still counts under the classic project and that project's tags, while new work runs in the upgraded project.

To see the full picture, her tracker keeps both IDs and adds their usage together. It has to store the pairing itself, since no field links the two IDs. The project tag endpoints (beta, header `ce-project-tags-2026-10-09`) accept either one.